**How long files stay on Team and Enterprise plans**

An agronomist joins a seed company that uses Claude on a Team plan. After a season of trial analyses in Claude Science, she wants to revisit her yield charts next spring and asks how long they will be kept and in whose account they sit.

On Team and Enterprise plans, Claude Science files are stored in the organization's account. This covers the files she attaches and the figures, tables, and other files that Claude makes in the chat. They are kept under the organization's retention policy, so that policy is what she should look at to learn how long her charts remain.

Her files aren't shared with other members unless she shares them. The organization, however, may be able to access them through data exports.